**Sending or suppressing Claude Code's hint headers**

Headers such as `x-claude-code-request-class` and `x-claude-code-compaction` are Claude Code's gateway hint headers, and they go out by default when Claude Code connects directly to the Anthropic API. To get them on a custom proxy, or on a third-party provider like Amazon Bedrock or Claude Platform on AWS, set the environment variable `CLAUDE_CODE_GATEWAY_HINT_HEADERS` to `1`. To drop them everywhere, use `0`, keeping in mind that this also removes them from direct API connections. Both values need v2.1.273 or later.

```bash
export CLAUDE_CODE_GATEWAY_HINT_HEADERS=0
claude
```